**`entries[]` in a Sentry event**

`entries[]` is the list of typed sections inside a Sentry event payload. The exception entry has `"type": "exception"` and a `data.values` list, where each value holds `type`, `value`, `module` and `stacktrace.frames`. Each frame carries `filename`, `function`, `lineNo`, `colNo`, `context`, `vars` and `inApp`. The sentry-api skill in Anthropic's claude-tag-plugins repository notes that frames run from outermost to innermost, which makes `frames[-1]` the crash site.

```json
{"type": "exception", "data": {"values": [
  {"type": "ValueError", "value": "...", "module": "...",
   "stacktrace": {"frames": [{"filename","function","lineNo","colNo","context","vars","inApp"}, ...]}}
]}}
```